# Questions and answers: extending Claude Code and learning it

*Our internal system can send webhooks. Can those events reach a Claude Code session?*

Yes. Claude Code, Anthropic's agentic coding tool, has a feature called Channels that pushes events into a session, and your own webhooks are one of the sources it accepts.

*Does Channels work with messaging apps too?*

It does. Besides custom webhooks, Channels can push events from Telegram, Discord, and iMessage into a Claude Code session.

*We want an agent shaped around our own workflow. What should we build it with?*

Build it with the Agent SDK, the best option for custom agents. Your agent is powered by Claude Code's tools and capabilities, and you have full control over its orchestration, tool access, and permissions.

*How do I choose between Channels and the Agent SDK?*

Look at what you need. If you want outside events delivered into a Claude Code session, choose Channels. If you want an agent of your own for a fully custom workflow, choose the Agent SDK.

*Is there training available for people new to Claude Code, and what does it cost?*

Claude Academy (https://academy.claude.com/) has self-paced courses, and they are free. The catalog includes "Claude Code 101" (https://academy.claude.com/courses/claude-code-101) and "Claude Code in Action" (https://academy.claude.com/courses/claude-code-in-action).